**The `{session_id}` template variable in `s3_uri`**

`{session_id}` is a template variable that can serve as a folder name in `skills.s3_mount.s3_uri`, the S3 skills folder field of the Anthropic Terraform provider's `anthropic_beta_bedrock_agent` resource (a Managed Agents agent on Amazon Bedrock). Those characters are sent exactly as written. The service replaces them with each session's own ID when that session is created.

```terraform
s3_uri = "s3://bucket/folder/{session_id}/"
```